**I always treated "can read the webhook" as "can read its signing secret". Is that how the read wildcards behave on Claude Platform on AWS?**

It isn't. The `Get*` and `List*` IAM wildcards expose these resources while withholding their secret parts:

| Readable | Never revealed |
| --- | --- |
| Each vault | Credential secrets |
| Each webhook | Signing secrets |
| Registered encryption key ARNs and metadata | Key material |
| The organization's telemetry destinations | Header values |

A principal with the wildcards can therefore see that a webhook exists and view it, yet cannot obtain the secret used for signing. The managed policies `AnthropicReadOnlyAccess`, `AnthropicInferenceAccess` and `AnthropicLimitedAccess` include these wildcards. Keep in mind that the same wildcards do expose real content elsewhere, such as file contents and batch results.